# How to Let the Zoom Meeting SDK Render Your Custom Layout on Windows

This guide covers the SDK-rendered approach described by the Meeting SDK (Windows) skill in the Zoom plugin of anthropics/knowledge-work-plugins. You arrange the layout and the SDK produces the pixels.

**Check the fit.** The skill recommends this approach for standard meeting applications, for rapid development with less code, and for projects that need no pixel-level access. It gives you no raw video frames, no custom filters or effects, and no way to render in your own graphics engine. Each container has a single rendering surface, and videos cannot pop out into separate windows, because elements are regions within one container.

**Provide a window.** Your Win32 window hosts a child window (HWND) that the SDK creates and renders into through D3D11.

**Manage the manager and container.** Use `CreateCustomizedUIMgr()` and `DestroyCustomizedUIMgr()` for the manager, and `ICustomizedUIMgr::CreateVideoContainer()` and `DestroyVideoContainer()` for the container.

**Add video elements.** `ICustomizedVideoContainer::CreateVideoElement()` creates them. An `IActiveVideoRenderElement` has `Start()` and `Stop()`, while an `INormalVideoRenderElement` has `Subscribe(userId)`.

**Lay them out.** Position each element with `IVideoRenderElement::SetPos(RECT)`, and control its visibility with `Show()` and `Hide()`.

**Use what is built in.** Active speaker tracking comes from `VideoRenderElement_ACTIVE` and screen share display from `ICustomizedShareRender`. In the alternative self-rendered approach, where the app draws raw frames itself, speaker tracking is manual and screen share has to be displayed manually from raw data.